An airline catering company's developer opens an old Python environment to start splitting Claude Enterprise spending by kitchen. It is unclear whether the company can label its claude.ai projects at all, or whether every Claude product ties its usage to a project.

Two prerequisites for the Usage and Cost Analytics API's beta reports by project tag come up here. The first is access to project tags, the labels such as `cost_code` that go on projects. The support article "Track spend by cost code with project tags" answers the developer's doubts: it says who has access, how to set up tags, and which products record a project.

The second is current tooling. Anyone using an SDK or the `ant` CLI needs its latest version, so the old Python SDK gets upgraded first. A tag key, tagged projects and an Analytics API key with the `read:analytics` scope are also required.